**A Major Version with a Small Diff: Reading the 1.0 Boundary of the `anthropic` Python SDK**

A jump in major version often suggests a rewrite. For `anthropic`, the Python SDK for the Claude API, the step from the final 0.x release to 1.x was kept small on purpose. Methods were not restructured, and code does not have to adopt any new pattern. The changes fall under three headings.

*Removals.* Parts of the SDK's surface that had long been marked deprecated are gone in 1.x. A project that still relies on any of them has edits to make.

*HTTP library.* The layer that carries requests was `httpx` in 0.x. In 1.x it is `httpx2`, which is a maintained fork of `httpx`. Modules that import `httpx` deserve a look, because they may hand `httpx` objects to the SDK.

*Python floor.* The oldest interpreter that 1.x supports is Python 3.10. A project that declares support for anything earlier has to lift that minimum before it can take 1.x.

Consider a command-line tool whose manifest allows Python 3.9 and that has one module containing `import httpx`. Its maintainer has three things to examine: the declared Python floor, which must move to at least 3.10; that module, in case it passes `httpx` objects to the SDK; and any use of removed, formerly deprecated features. The rest of its SDK calls need no redesign.

For the exact list of changes, the maintainer turns to `MIGRATION.md` in the SDK repository, which overrides any upgrade guide that says something different.